**The `apply-seccomp` helper in Claude Code's Linux sandbox**

`apply-seccomp` is a helper belonging to the Linux sandbox in Claude Code, Anthropic's terminal coding tool. Starting with version 2.1.92, it ships in both the npm build and the native build. Including it in both restored unix-socket blocking for commands that run inside the sandbox.